**My Claude agent sometimes keeps calling tools over and over. How do I limit the number of rounds?**

There are two tools for limiting calls in a Claude API agent loop. The first is a cap on calls per task, which your application code counts and enforces. It is a stop, meaning the model can't see it. The second is a last-call message, a signal the model can see but nothing enforces. On the turn before the cap, tell the model its next call is its last, so that it answers instead of being cut off. Check first how your target model treats such text near tool results, since some read it as a possible prompt injection.